**Q: Does an "allow" in a Compliance API remote session transcript only ever cover that single tool call? I've always assumed one approval equals one call.**

An allow can reach further than one call. On a Control block (`type: "control"`) with `subtype` `permission_response`, returned by the "Retrieve remote session messages" endpoint, the `scope` field says how far:

- `once`: this call.
- `session`: later calls of the tool in this session.
- `site`: later calls for one website.
- `always`: the user's other sessions too.
- `other`: more than this call, in another way.

Your assumption matches only `once`. The field is null on a deny and when the reach is not known, so a null on an allow shouldn't be read as `once`. More values may be added to `scope`.